**Q: I'm building a host-side app from the Zoom plugin's Windows captions example, and I took it that the sample approves people's requests to start captions on its own. Does it?**

No, it neither approves nor denies them. In the Zoom plugin's Windows Meeting SDK captions example (anthropics/knowledge-work-plugins repository), `onStartCaptionsRequestReceived` is called when someone requests to start captions, and it receives an `ICCRequestHandler* handler`. A comment marks this method as the place where the host can approve or deny the request. The example's own code stops short of that decision: it only logs that the request arrived and never uses `handler`.

```cpp
void ClosedCaptionControllerEventListener::onStartCaptionsRequestReceived(
    ICCRequestHandler* handler
) {
    std::cout << "Caption start request received" << std::endl;
    // Host can approve or deny here
}
```